Advolve is a small B2B Service-as-a-Software company that describes itself as AI-native. It uses Claude, accessed through the Claude Platform, as the central orchestrator of its AI platform. With Claude in that role, the platform automates the entire digital customer acquisition process. Anthropic's case study on Advolve lists the company under professional services and says the platform enables businesses to reach human-level performance in managing multi-million dollar advertising budgets.